**Glossary: five terms for extending a Managed Agents agent**

These entries apply to Claude Managed Agents, which is in beta and requires the header `managed-agents-2026-04-01`.

**Custom tool.** A user-defined operation that your application performs on the agent's behalf. You specify which operations are available and what each returns, and Claude determines when and how to call them. The counterpart in the Messages API is the user-defined client tool.

**Custom tool call.** The structured request that Claude emits when it wants a custom tool to run. Claude never executes the tool. Your code carries out the operation and sends the result back to the session. These calls belong to the tool calls that pause a session, so the application has to receive each one and answer it.

**`permission_policy`.** A setting that custom tools accept. The value `{"type": "auto"}` makes the server check every call to that tool. Execution still happens in your code, which should therefore run only the calls that were allowed. The Java and PHP SDKs spell the field `permissionPolicy`, and the C# and Go SDKs spell it `PermissionPolicy`.

**Environment worker.** For sessions in a self-hosted sandbox, the component that can serve custom tools from the sandbox. The tools it serves can include wrappers around an MCP server inside your own network.

**Web tool restrictions.** Extra settings on the `web_search` and `web_fetch` entries in the `configs` array of the built-in toolset, `agent_toolset_20260401`. Alongside `enabled` and `permission_policy`, those two entries accept domain lists that control which sites can be reached, a cap on fetched content, and a search location that localizes results. On Amazon Bedrock, the web fetch and web search tools are not available.